# Code review: token files for a Claude Desktop on 3P design system

A teammate is hand-writing a design system, the folder of brand files that Claude follows when it makes designs and decks in Claude Desktop on third-party (3P), and plans to ship it as a plugin. The change contains `README.md` and a `tokens.json` whose `color` part reads:

```json
"color": {
  "themes": [{ "id": "light", "name": "Light" }],
  "tokens": [
    { "name": "brand", "value": "blue", "usage": "Main buttons." },
    { "name": "brand", "value": "#ffffff", "usage": "Text on brand." }
  ]
}
```

**Color format.** Write colors as hex, `rgb()`, `hsl()`, or `oklch()`. Replace `"blue"` with `"#0b5fff"`.

**Duplicate name.** Each name may be used only once. Rename the second token `on-brand`.

**Structure.** The `themes` and `tokens` keys are right. Keep the rest of Anthropic's example layout too: `"version": 1` at the top, `type` with `fonts`, `families`, and `groups` of `styles`, then `spacing` and `radius`. Every color, text style, spacing, and radius value needs a name and a usage note.

**Missing `tokens.css`.** A hand-written design system consists of `README.md`, `tokens.json`, and `tokens.css`. Claude Desktop 6.6395.0 or later generates the stylesheet from `tokens.json` for a folder added in Settings, but plugins must always include it. Start with:

```css
:root {
  --brand: #0b5fff;
  --on-brand: #ffffff;
}

@font-face {
  font-family: "Acme Sans";
  src: url("fonts/AcmeSans-Regular.woff2") format("woff2");
  font-weight: 400;
}
```

The stylesheet carries the same values as `tokens.json`, including classes for text styles, and it loads the fonts in designs. Repeat each later `tokens.json` edit in it.

**First comment.** If someone adds this folder in Settings on 6.6395.0 or later, Claude Desktop replaces any `tokens.css` whose first comment says it was generated from `tokens.json`.